Anthropic's Consumer Terms of Service and Privacy Policy do not apply to use of the Claude for Work plan (Team or Enterprise) where Anthropic acts as the data processor. Use of a Claude for Work plan account is governed by the agreement between Anthropic and the member's organization, and the organization's Primary Owner, who manages members' accounts, is the contact for its details.